**How many labels can one file return?**

*Sizing a database table. When the Compliance API says `found`, is that the full set?*

Plan for up to 16, and don't assume completeness. In Claude's Compliance API, the `purview_sensitivity_labels` object reports the Microsoft Purview sensitivity labels that an uploaded file had. When its `type` is `found`, the `labels` array holds as many as 16 labels that Anthropic found in the file.

Two caveats apply. The array can be empty, so your table needs to allow a `found` record with zero label rows. It can also be incomplete, meaning the file may carry a label that isn't listed. This reporting is in beta for Claude Enterprise organizations.